**Two routes to a 1080p master in QuickDesign, compared**

A 1080p video can be reached in two ways with the QuickDesign CLI. One route generates at 1080p directly. The other generates at 720p and then raises the resolution with `topaz-video-upscale`, the Topaz upscaling model. The QuickDesign skill in the claude-plugins-community repository favors the first.

**Quality of the master.** The skill states that, in most cases, Seedance R2V (reference-to-video, offered in the CLI with Seedance 2.0) at 1080p gives a cleaner result than 720p plus Topaz. It therefore warns against treating the upscale as a substitute for generating at 1080p from the start.

**Where the detail comes from.** The upscale route cannot supply detail that the 720p frames lack. Topaz, as the skill describes it, invents plausible textures from the surrounding context. Faces survive this reasonably well, whereas small product features such as engraving and label text can soften.

**Motion problems.** Upscaling offers no repair for a shaky or motion-blurred clip. The skill calls the model "purely a resolution upscale" and says that motion artifacts already in the footage stay.

**Charge for the upscale step.** The second route includes a pass that is billed by the second according to resolution. QuickDesign's rates for `topaz-video-upscale` are 1 credit per second at 720p, 2 at 1080p and 8 at 4K. A 30-second clip at the 1080p rate thus costs 60 credits for the upscale, and the same clip at the 4K rate costs 240.